The Claude marketplace listing for the Rally MCP plugin (rally-mcp) carries a warning: "Only use plugins from developers you trust." It gives the reason as well. Anthropic does not control which tools developers make available, and it cannot verify that those tools will work as intended or that they won't change.